**Effects of `store.model_request_retention_days` at `0`**

`store.model_request_retention_days`, set to `0` on a self-hosted Claude Managed Agents server, ends the records that link each model reply to its session and people. It also deletes existing records from your database permanently, usually within 2 hours of the last restart. Backups keep their copies. Afterward the server can't find the session behind a reply. Order matters, because an earlier release fails to start with this setting: upgrade every server to the latest release, set the value, and then restart the servers.